Someone who wants Claude to work inside a Google Sheets spreadsheet can have it run a specialized spreadsheet agent there. The plugin that provides this agent is Autosheet, built by Talarian. Its entry in the Claude marketplace, where it can be added to Claude, sums it up in five words: "Agent for Google Sheets work".